**Does Sealed Safety Data fall back to Anthropic's storage when my bucket is down?**

*I've been assuming that if our S3 bucket rejects writes, Anthropic just keeps the data on its side until we're back. Is that right?*

That assumption is wrong. For Enterprise Frontier Safeguards (EFS, in beta) with a customer-owned Amazon S3 bucket, Anthropic doesn't redirect Sealed Safety Data to Anthropic-managed storage when it can't write to your bucket. What it does is retry the writes, and only for a limited time. An outage therefore puts data at risk of being lost. Restore the bucket as soon as you can, and if the failure has lasted more than about an hour, tell your Anthropic account team at once.